**A teammate told me to set `MCP_SDK_GENERATION=v1` in Claude Code and called it a harmless fallback. Is there any downside?**

There are two. With `MCP_SDK_GENERATION` set to `v1`, Claude Code runs in compatibility mode and keeps every MCP server on the earlier handshake. In that mode you go without MCP tasks, and the checks on MCP OAuth sign-in are weaker. The setting is also not selective: it covers all of your MCP servers rather than only the one giving you trouble.

Timing matters as well. Claude Code reads this variable once per process, so changing it during a running session does nothing until you launch `claude` again.

```bash
export MCP_SDK_GENERATION="v1"
claude
```